# Decision Guide: Choosing a Thinking Type in the Claude API

A request to the Claude API can set `thinking.type`, and the Claude Models API reports which values a given model accepts. The relevant object is `ThinkingCapability`. It has two fields: a `supported` boolean, and `types`, a `ThinkingTypes` object that lists supported thinking type configurations under the keys `adaptive`, `between_tools`, `disabled` and `enabled`. Each key holds a `CapabilitySupport` object, whose boolean `supported` gives the answer for that type.

**Should the model decide for itself?** Look at `adaptive`. With thinking type 'adaptive', the model decides whether to think and how much to think. The key says whether the model accepts that type.

**Should the caller set the budget?** Look at `enabled`. Thinking type 'enabled' is extended thinking with a `budget_tokens` value set by the caller.

**Should thinking be off, with progress notes returned as thinking blocks?** Look at `between_tools`. Thinking type 'between_tools' turns thinking off, and any short progress updates that the model writes between tool calls come back as thinking blocks.

**Should thinking simply be off?** Look at `disabled`, the key for thinking type 'disabled', which means thinking turned off.

Whichever type is wanted, check the key with that exact name. The keys of `ThinkingTypes` are meant to be read one at a time, so the value of one does not settle the value of another. A model can, for example, report `enabled` as false while reporting `disabled` as true.